**Am I right that the Mintlify plugin lets Claude edit my docs directly, so I don't have to paste pages into the chat and copy the results back?**

Yes. The Mintlify plugin in the Claude plugin marketplace gives Claude direct access to your Mintlify project. Claude can read your content and edit it through Mintlify's MCP server, which is the connection the plugin uses to reach the project. That access sits alongside the plugin's other contribution, reference knowledge of Mintlify's components, navigation patterns and configuration settings, so Claude has both the project's actual pages and the syntax for changing them.